A sync of an organization plugin marketplace on Claude's Team and Enterprise plans begins with Cowork comparing the repository's latest commit to the last-synced commit. When nothing has changed, the sync is skipped. When there are changes, Cowork reads the manifest, validates each plugin, and updates the marketplace's plugins to match the repo's current state. Depending on how many plugins there are, this can take up to 30 minutes. A failed sync leaves members on the last synced version of each plugin; the admin should read the failure message, fix the repo, and re-sync.